The credential type `gcp_service_account_key` gives Claude access to a Google API through a Claude Tag Bundle. Claude Tag obtains an access token from Google and adds it to Claude's request. The credential's `auth` object has two required fields besides `type`. `key` is secret and holds the text of a Google Cloud service account's JSON key file as a string. `scope` holds one or more OAuth scopes separated by spaces, for example `https://www.googleapis.com/auth/devstorage.read_only`. The Claude Tag API, which manages these credentials, is in beta and available only to Claude Enterprise organizations.